**Briefing: pptxgenjs mistakes that slip through when a deck is generated**

Anthropic's pptx skill lists several ways a theme-and-placeholder deck made with `pptxgenjs` goes wrong. Four are summarized here.

*Scheme colors in hex-only options.* Nearly every color should come from `const C = pres.SchemeColor`, where `C.text1`/`C.text2` stand for the theme's `dk1`/`dk2` and `C.background1`/`C.background2` for `lt1`/`lt2`. The options `valGridLine.color`, `catGridLine.color` and `shadow.color` take hex only, as do `invertedColors` or more than one `chartColors` on a bar chart with one series. The library writes a scheme color there as `<a:srgbClr val="bg2"/>` and does not complain. Read those values from `THEME`, the deck's theme object, and expect them to stay fixed if the theme later changes.

*Misspelt names.* Slides are created with `addSlide({ masterName, sectionTitle })` and filled with `addText("…", { placeholder: "title" })`, omitting position, size and color. A typo in `masterName` produces the blank layout; a typo in `placeholder` produces a loose text box at 0,0. Neither is reported.

*Placeholders that only half apply.* The name is enough for `title`, `body` and `chart` placeholders. An image takes only x and y and appears at 1" × 1" without `w`/`h`. `addTable({ placeholder })` also takes only x and y, so `w` is always required. A table that auto-pages ignores the placeholder and runs off the slide. It needs `x`, `y` and `autoPageSlideStartY` (equal to `y`), a layout `margin` whose bottom clears the footer, and continuation titles filled through `slide.newAutoPagedSlides`.

*Stray sections.* Any slide lacking `sectionTitle` ends up in a "Default-N" section. A table's continuation slides end up there as well when all sections were declared up front, so `pres.addSection({ title })` goes immediately before each section's first slide.